**Troubleshooting Claude Tag after launch**

These entries cover Claude Tag, Claude working in Slack channels on Team and Enterprise plans.

**A tool returns 401 or 403 in one channel but works in others.** Check whether that channel has its own credential for the same host. Claude Tag's access is set at three scopes (the organization-wide Slack page, a workspace, a channel), and the narrowest scope holding a credential for a host is the one used. A rejected channel credential stays rejected, because Claude Tag doesn't fall back to the workspace's or the Slack page's credential.

**New instructions or a new plugin seem to have no effect.** You may be testing in an old thread. Skills, plugins, and custom instructions are fixed when a thread starts. Connections (Claude Tag's own sign-ins to tools) and domain rules are different and apply on every request, so a connection added mid-thread works once you name the service. Test any configuration change from a new top-level thread.

**Claude Tag isn't present in a channel.** Pairing covers the whole workspace, but people can tag Claude Tag only in channels it has joined. It joins the public channels selected at launch, if the Launch step listed any. After that, members bring it in one channel at a time, and it joins by itself only where an admin has set an auto-join channel-name rule. An admin may also have limited it to specific channels.

**Some people on Slack Enterprise Grid can't DM Claude Tag.** One-to-one DMs require the person's home workspace to be paired. A Slack Org Owner or Org Admin who sends `@Claude connect` receives both a `workspace_…` code, which covers one workspace, and an `enterprise_…` code, which covers the whole grid. Pairing the grid makes DMs work for everyone.